The `recalc.py` script of the `xlsx` skill, as documented in the dcf-model skill of Anthropic's anthropics/financial-services repository, reports its check of an Excel file as JSON. The `status` field is "success" or "errors_found", `total_errors` counts the errors, and `total_formulas` counts the formulas in the file. If errors are found, `error_summary` gives a `count` and cell `locations` per error type:

```json
{
  "status": "errors_found",
  "total_errors": 2,
  "total_formulas": 42,
  "error_summary": {
    "#REF!": {
      "count": 2,
      "locations": ["DCF!B25", "DCF!C25"]
    }
  }
}
```